**The Zoom plugin's fix pattern for remote video after a transfer**

The Zoom plugin's fix pattern for missing remote video after a Video SDK waiting-room transfer has three parts. First, bind event listeners once and gate their logic by the current session mode. Second, on joining the main session, do both an immediate render pass over `getAllUser()` and a short retry or poll window for streams that become available late. Third, handle the `peer-video-state-change`, `user-added` and `user-updated` events.